**Do idle environments get cleaned up automatically?**

*We have a Claude Managed Agents environment that nobody has touched in weeks. Will its ID still work, and will it be the same revision as before?*

The ID will still work. In Claude Managed Agents (beta), an environment is the saved sandbox configuration that sessions reference by ID, and it persists until you archive or delete it.

Revisions are a different matter, because environments are not versioned. Nothing in the environment records what it looked like before someone updated it. If your team edits an environment frequently, maintain a change log of your own, noting what changed and when. That record is how you later determine which configuration a particular session actually used.